**Decision Record: Why Panorama Selected Claude in Amazon Bedrock**

*The company.* Panorama is a small education company in North America. It gives K-12 educators Claude-powered AI tools that turn fragmented student data into actionable insights while keeping strict privacy standards for sensitive educational information. Its product from Anthropic is the Claude Platform, its partner is AWS (Amazon Web Services), and it reaches Claude through Amazon Bedrock.

*The constraint.* Security ruled out one class of tools. John Kennedy, formerly founder and CEO of Mesa, a company Panorama acquired in 2023, explains: "Standard AI tools that improve by learning from user interactions simply cannot be used with sensitive student data due to privacy concerns."

*The criteria.* Anthropic's case study gives two reasons for the choice: performance quality, and the security capabilities essential for handling sensitive student information.

*The evidence.* The comparison came from Panorama's own testing. In Kennedy's words, "Claude outperformed alternatives in our internal evaluations while meeting our strict security requirements." The case study does not name the Claude version or the alternatives tested.

*The deployment.* Kennedy's assessment of the arrangement is that "Using Claude in Amazon Bedrock addresses data security concerns completely, ensuring we fulfill our obligation to protect sensitive student information while still delivering powerful AI capabilities." The case study credits a combination of two things: the secure and private infrastructure of Amazon Bedrock, and Claude's security features. Together, it says, they create an environment where Panorama can analyze student data while complying with district privacy requirements and regulations.